**Total beginner: CloudTrail would show the same EFS review role for everything, so how would a customer separate a delete job from normal work?**

By the source identity, a label in which Anthropic names each session's job and which CloudTrail records. The review role for an Enterprise Frontier Safeguards (EFS) customer-held S3 bucket accepts exactly three. `anthropic-efs-review-cases` and `anthropic-efs-review-responses` each carry all of the role's non-removal grants, such as writing cases and reading responses, and neither can delete. `anthropic-efs-review-removal` is the only one that deletes, and its S3 actions are limited to listing versions and permanently deleting review cases, summaries and notices. A deletion through this role will always carry the removal identity.